On-call engineers for a translation service get an alert that should have been rare: a Claude API request ended in a refusal even though fallback, the retry of declined requests on another model, is configured. They want a runbook.

Step one is to find the cause in the response. The likely causes, ranked from most common down, are:

1. Every model declined, and `model` names the last one.
2. Server-side fallback excludes the refusal's category.
3. Server-side fallback is set to `"default"`, and the category has no recommended model.
4. The fallback model couldn't run; `stop_details.recommended_model` names a model when it was rate limited or overloaded.
5. The request skipped the fallback, for instance when a background worker sent it.

Step two is for the service to retry on another model itself, provided the category allows that.